**Token counting is GA on Bedrock, so I assume it covers Fable 5.2 and Mythos 5.2?**

That isn't established. Token counting is marked as supported on Amazon Bedrock overall, but for Claude Fable 5.2 and Claude Mythos 5.2 on Bedrock its status is unconfirmed. Unconfirmed has a specific meaning here: it hasn't been verified either way. It is neither a "yes" nor a "not supported".

The general marking doesn't carry over because Bedrock serves both models on the `bedrock-runtime` endpoint only, and overall Bedrock availability doesn't settle what they support. Verify that token counting works for your model on Bedrock before you build logic that depends on it.